**I run a small sales team and we have no developers. I've understood that we could connect Claude to Pipedrive without building anything, as long as we pay for Pipedrive. Is that correct?**

Yes, that is what the listing for the official Pipedrive connector says. Among its reasons for using the connector, it states "No coding or custom integrations required" and "Available on all paid Pipedrive plans". A team without developers therefore has no code or custom integration to write in order to let Claude work with its Pipedrive CRM data. The availability statement covers paid plans, and it covers all of them, according to the listing in the Claude marketplace.